**Briefing: LMTY Skills in the Claude marketplace**

LMTY Skills is a plugin in the Claude marketplace that supplies AI skills for company and market research. The plugin goes by two names. Its title is LMTY Skills, while the marketplace name, which forms the end of its address, is `competitive-skills-by-lmty`. The full address is https://claude.com/marketplace/plugins/competitive-skills-by-lmty.

The marketplace listing names four uses for the plugin:

1. **Company research.** A user can research any company.
2. **Market tracking.** A user can follow how their market and their competitors are moving.
3. **Deal preparation.** A user can prepare for competitive deals.
4. **Public perception.** A user can see what people say about them in public.

These four uses point in different directions. The first concerns a company of the user's choosing. The second concerns movement in the user's own market and among its competitors. The third is tied to a particular kind of event, the competitive deal. The fourth turns back toward the user, since its subject is public comment about them.

On availability of the code, the listing is two words long: "Open source." LMTY Skills is therefore an open-source plugin, and its stated field is research on companies and markets.